**Reusing a config file across Claude organizations**

*I have a YAML file of workspace limits keyed by `rate_limit_id`, built against our staging organization. Can the production organization use it as is?*

No. Rate limit IDs in the Claude Rate Limits API differ among organizations, so staging's IDs can't be assumed to work in production. Key the file by model ID and resolve the ID in each organization you manage, with that organization's Admin API key in `ANTHROPIC_API_KEY`. In the Python SDK:

```python
client = anthropic.Anthropic()

for entry in client.organization.rate_limits.list(model="claude-opus-5-6"):
    print(entry.id)
```

The `model` parameter works on the organization endpoint only, and a model string that matches no group returns a 404 error. Setting workspace limits is unavailable on Claude Platform on AWS.